Enable artifact connectors, the Claude Team and Enterprise setting that lets artifacts read from and write to connected apps, works on a per-user basis. Each user connects their own apps, and that holds even when the artifact is shared. One exception exists: a dashboard shared with live sharing shows results from the connection of the editor who shared it.